An architecture studio's project portal lists everything stored for Claude in one table: site surveys that staff uploaded and cost charts that Claude produced by running code. Every row has a save icon, and clicking it on a survey yields a 400 error.

The Files API on the Claude API allows downloads only for files created by skills or the code execution tool. A file that the developer uploaded cannot be fetched back, and trying returns 400. Each file's metadata says which case applies: content can be downloaded only when it shows `"downloadable": true`. In Python, the portal can look it up before drawing the icon:

```python
file = client.files.retrieve_metadata(file_id)
print(file)
```

The charts keep their icon. The surveys lose it, and the studio serves those originals from its own storage.